Andy Edmonds, Product Manager at Quora, said in Anthropic's October 8, 2024 announcement that the Batches API "provides cost savings while also reducing the complexity of running a large number of queries that don't need to be processed in real time." He called it very convenient to submit a batch and download the results within 24 hours, and said this frees up time for Quora's engineers to work on more interesting problems.